A backend developer searches the deployed code for a function call he remembers merging, and the search returns nothing. He starts to suspect a bad revert. The On-Call Kit, Anthropic's reference setup for putting Claude in an incident channel, has a rule for this in its deploy-rollout triage reference: "Suspect the instrument before the system" when evidence says something impossible. Its fictional incident illustrates the point. The code search reported that the webhook-send call "wasn't in the file" on the deployed revision, although the template history showed it. The search tool had silently skipped the file after mis-detecting it as binary. A read pinned to a commit SHA showed the call had been present all along, and an hour was lost to the tool. The developer should read the file at the exact SHA before chasing a revert.